**Q: My understanding is that a protocol from the clinical-trial-protocol skill is still labeled a draft after Step 4 and needs several outside reviews. Is that correct?**

Yes. The example Step 4 summary in this skill from Anthropic's healthcare plugin carries a DRAFT disclaimer that calls the protocol preliminary and names five requirements:

```
⚠️  DRAFT STATUS: This protocol is preliminary and requires:
  • Biostatistician review and validation of sample size
  • Clinical expert review of all content
  • IRB approval before implementation
  • FDA Pre-Submission or IND/IDE feedback
  • Legal/compliance review
```

IRB stands for Institutional Review Board. IND (Investigational New Drug) is the pathway the skill uses for drugs, and IDE (Investigational Device Exemption) is the one it uses for medical devices.